Mei writes plugins for a game studio and wants to know whether anything in hers would be left out when the team's collection loads into claude.ai, even though the overall check passes.

She should read `plugin_warnings` in the report from Validate Plugin Marketplace Archive (`POST /v1/organizations/plugin_marketplaces/validate_archive`). The array has one entry per plugin with warnings, holding the plugin's `name` and a `warnings` array:

```json
{
  "name": "name",
  "warnings": [
    {
      "error_code": "marketplace_sync_zipball_symlink_dangling",
      "message": "message"
    }
  ]
}
```

Each `error_code` is a stable identifier for the kind of warning, and more codes may be added. The `message` says what the warning is about, such as what would be left out and why, and what to do, if anything. Warnings never turn `valid` false.

This Plugins API endpoint is available to Claude Enterprise organizations only, not Claude Platform (Claude Console) organizations or organizations with HIPAA readiness enabled.